**Q: Surely the efficiency gains are what Prosper Global values most about getting Claude into country offices?**

Not according to Nayid Orozco, who runs the humanitarian organization's Claude deployment. Orozco told Anthropic that country teams hold the deepest knowledge of the contexts they work in, and that giving them Claude lets them build on that knowledge and do their own analysis instead of waiting on the center. The result Orozco described is more direct program action, more data-driven decision making, and a more organic approach to adaptive management, moving away from traditional top-down models toward locally led action. In Orozco's words, "More than any single efficiency gain, that is what we think matters most about expanding Claude to the field."